# How to turn on contribution metrics in Claude Code

Contribution metrics show how much of a team's GitHub output was produced with Claude Code assistance. At their launch on January 29, 2026, Anthropic offered them in beta to Claude Team and Enterprise customers.

## Setup steps

1. Install the Claude GitHub App for your organization.
2. Go to **Admin settings > Claude Code** and toggle on **GitHub Analytics**.
3. Authenticate to your GitHub organization.

After these three steps, metrics begin populating automatically as your team uses Claude Code. You do not need external tools, and you do not need to build a data pipeline.

## Where to look

Open the Claude Code analytics dashboard that your workspace already has, because the contribution metrics appear there. Workspace admins and owners have access to this dashboard.

## What you will see

The GitHub integration supplies three data points:

| Data point | What it shows |
|---|---|
| Pull requests merged | Pull requests (PRs) created with and without Claude Code assistance |
| Code committed | Lines of code committed to your repositories with and without Claude Code assistance |
| Per-user contribution data | Contributions by user, for identifying adoption patterns across your team |

The first two rows each cover both assisted and unassisted work, so you can see the two side by side. Use the third row when your question is about adoption among team members. Anthropic's documentation has detailed setup instructions and guidance on interpreting the metrics.